# How to change, keep or clear a Claude Tag setting

The Claude Tag API (beta header `experimental-claude-tag-2026-10-21`, Claude Enterprise organizations only) applies partial updates through a `settings` object.

**1. Pick the operation.** Update Slack Channel and Update Slack Workspace must have `settings` (`Settings` in the C# and Go SDKs). Set Up Slack Channel can take it or go without.

**2. Decide what happens to each setting.** All six (`enabled`, `instructions`, `model`, `environment_id`, `guest_policy` and `reply_mode`) are optional.

- Send a value to store it.
- Omit the setting to leave it unchanged.
- Send `null` to clear it, so the channel or workspace inherits it again. The reply mode and a restricted pool follow their own rules here.
- Send blank instructions to clear the instructions.

**3. Build the body.** This channel update sets a model and clears the guest policy:

```json
{
  "settings": {
    "model": "opus",
    "guest_policy": null
  }
}
```

The `model` value is the default for new and running sessions. It can be a model ID or a model line such as `opus`, up to 128 characters, and the organization must be able to use it with Claude Tag.

The guest policy is an object that governs what Claude does while a Slack guest is in the channel. Once it's cleared, the nearest broader level that sets one supplies it. If none does, `{"type": "restrict"}` applies. The four omitted settings keep whatever they held.

**4. Read the response.** It holds all six settings, including the ones that the request left out.